Adding one more breakdown broke a fitness app's weekly report. It used to split Claude costs by the `product_line` label, and it began returning `400` errors once the developer also asked which model the money went to.

```text
group_by[]=tags.claude_project[product_line]&group_by[]=model
```

For the Usage and Cost Analytics API's beta project tag reports (header `analytics-usage-cost-2026-08-24`), `model` counts as another dimension. When a request groups by project or project tag plus one or more other dimensions, the longest range is 3 days, and seven days exceeds it. `time_bucket_width` must be `1d` or left unset, because `1h` and `1m` are not supported for this combination. Up to 5 project tags can be in `group_by[]`, and `ending_at` is required.

To cover the week, the developer sends three requests of at most 3 days each.